**`desktop` policy blocks and `orgPluginSettings` in the Claude apps gateway**

`desktop` policy blocks in the Claude apps gateway gained support for newer Claude Desktop keys in Claude Code 2.1.260 (September 3, 2026). The keys included these two:

```
userPluginMarketplacesEnabled
userPluginUploadsEnabled
```

`orgPluginSettings` changed in the same release: the gateway began sending it in the list form that Claude Desktop 1.15200.0 and later read. Older desktops ignored it.